**Data controls API: three inputs**

The data controls API is how a platform offering Enterprise Frontier Safeguards (EFS, beta) on Google Cloud names the buckets and keys that Anthropic should use. It takes:

- **Project:** the number of the project that calls Claude.
- **Buckets:** the bucket name and project number for each region, found in Terraform's output.
- **Key:** the ID of your encryption key for each region.

Platforms that never created a key omit the customer-managed encryption key (CMEK) settings.